`application_type: "native"` and `application_type: "web"` are the two values recommended for Model Context Protocol (MCP) clients during Dynamic Client Registration, a mechanism deprecated as of protocol version `2026-07-28`. Native applications SHOULD use `"native"`; this group covers desktop applications, mobile apps, CLI tools, and locally-hosted web applications accessed via `localhost`. Web applications SHOULD use `"web"`; these are remote browser-based applications served from a non-local host.